# Passing arguments and the server name to MCP helper scripts in Claude Desktop

A helper script for a managed MCP server gained two inputs in Claude Desktop v3.6556.1 (2026-10-22). One is the entry's `name`, delivered in `CLAUDE_CODE_MCP_SERVER_NAME` to all of its helpers, including `oauth.clientSecretHelper`. The other is an argument list, which older releases disregard, so the script there starts without arguments. The list's field depends on the kind of `managedMcpServers` entry: local entries use `envHelperArgs`, while remote and web search entries use `headersHelperArgs`.